**When a Claude Code spell-check field in user settings has no effect**

A `language` value saved in your Claude Code user settings stops mattering in a session where the `--settings` file also configures spell checking, because Claude Code takes the whole configuration from a single place and doesn't mix fields. An organization's managed settings win first, the `--settings` file comes next, and user settings come last. This ordering governs the `spellcheck` setting, which turns on underlining of misspelled words in the prompt input.